**`"customEndpoint"` in Claude Code's `allowedProviders`**

`"customEndpoint"` is the value that admits an LLM gateway or proxy into `allowedProviders`, the managed setting (Claude Code v2.1.285 or later) that lists the services a managed machine may use to reach Claude. Listing the value is one of two steps. The administrator also sets the gateway's URL in the managed `env` block, and that block must belong to the same managed source that holds the list.

```json
{
  "allowedProviders": ["customEndpoint"]
}
```

The snippet shows only the list; add the gateway URL to the `env` block of that same source.